Two headings organize the five agent workflows listed in the reference implementation for the blog post "Building Effective Agents" by Erik Schluntz and Barry Zhang. Three workflows fall under Basic Building Blocks, and the remaining two fall under Advanced Workflows. This two-part grouping comes from the README of the Building Effective Agents Cookbook in the `anthropics/claude-cookbooks` repository on GitHub.